**My understanding is that the community skill in Social Posts Skills - Automations.app answers comments for you and hides the nasty ones. Correct?**

No. The skill, social-community-reply-drafts, works "without sending or moderating content," as the plugin's Claude marketplace listing puts it. What it does is triage comments that are supplied to it and then draft responses. Those drafts take one of two forms: respectful public replies intended for human review, or suggestions for a private follow-up. Posting a reply and moderating a comment both fall outside what this skill does.